A grant writer hands Claude a long job: go through a foundation's directory and gather deadlines from each listing. Then he sits watching the tab, afraid that clicking away will stop the work or that he'll miss a question.

Watching isn't required. Claude in Chrome, the browser extension on paid Claude plans, handles complex, multi-step workflows in the background and keeps working when he switches tabs. The condition is that Chrome stays open.

To avoid checking back, he enables notifications. He then gets an alert when Claude requires permission and another when it completes a task. He can draft his proposal in a different tab and return only when one of those alerts arrives.